A property-management firm plans an agent that routes maintenance requests from all its buildings through a vendor's MCP server. The agent should appear as itself in that system. Before booking engineering time, the developer wants a checklist of what has to be ready.

On Claude Managed Agents, this is done with workload authorization grants (WAG), a beta feature on the Claude API. Four things are required first:

1. The firm's organization has access, requested at https://claude.com/form/workload-authorization-grants.
2. The vendor's MCP server supports WAG. The server's documentation is the place to confirm this.
3. An agent exists that uses the server, meaning the MCP server is declared on the agent.
4. The developer has permission to create vaults and credentials in the workspace where the agents run.

With those settled, she can create a vault and add a `wag` credential to it.